Editors at a film post-production house want one assistant that checks render scripts on GitHub and reports progress in Slack. The Go developer has already stored the two logins separately and wonders whether they must be merged before a run can use both.

They can stay apart. In Claude Managed Agents (`client.Beta` in the Go SDK), credentials for MCP servers, the external tool servers that an agent declares, are kept in vaults. A session receives them through `VaultIDs` on `anthropic.BetaSessionNewParams`. A single vault is passed as `VaultIDs: []string{vault.ID}`, and because the field is a string slice, it accepts several:

```go
session, err := client.Beta.Sessions.New(ctx, anthropic.BetaSessionNewParams{
    Agent:         anthropic.BetaSessionNewParamsAgentUnion{OfString: anthropic.String(agent.ID)},
    EnvironmentID: environment.ID,
    VaultIDs:      []string{githubVault.ID, slackVault.ID},
})
```

Here `agent`, `environment` and both vaults were created earlier. Each vault holds credentials for MCP server URLs that the agent declares.